# Pairing session: "the worker wants the environment key"

Two engineers are debugging a self-hosted Claude Managed Agents setup. `ant beta:worker poll --on-work` claims work items and spawns a script, which starts a container for each session.

**Mira:** The worker in the container fails and asks for the environment key. Shall I inject `ANTHROPIC_ENVIRONMENT_KEY`?

**Tomas:** No. That key gives access to every session in the environment, so it stays outside. The container is meant to run on `ANTHROPIC_WORK_SECRET`, the per-session credential from `work.secret`, which covers memory stores as well. That error means we check two things: the version and the secret.

**Mira:** Which versions can run on the secret alone?

**Tomas:** `ant` CLI 1.32.0, Python SDK 1.5.0, TypeScript SDK 0.125.0, Go SDK 1.72.0, or anything later. Our image is new enough.

**Mira:** So the secret is missing. I assumed `--on-work` exported it.

**Tomas:** It doesn't set that variable for the spawned script. The work item arrives as JSON on stdin, and the script has to pull the secret out:

```bash
export ANTHROPIC_WORK_SECRET="$(jq -r '.secret // empty')"
```

**Mira:** I'll print it once to confirm.

**Tomas:** Test that it is non-empty instead. The value must never be logged, and it goes only to the sandbox serving that session.

**Mira:** What else should the container have?

**Tomas:** `ANTHROPIC_SESSION_ID` holds `work.data.id`, `ANTHROPIC_WORK_ID` holds `work.id`, and `ANTHROPIC_ENVIRONMENT_ID` holds `work.environment_id`. We forward `ANTHROPIC_BASE_URL` as it is.